**Claude Code says my computer went to sleep or its clock changed while connecting to an MCP server. Well, which was it?**

Claude Code can't tell, which is why it lists both possibilities. The full message reads:

```text
MCP server "<name>" connection timed out. Your computer went to sleep or its clock changed while connecting.
```

Two things triggered it. The connection to the MCP server timed out, and Claude Code noticed that the system clock jumped forward while the attempt was in progress. It has no way to distinguish a sleeping computer from a clock that was set forward. Connect again with the computer awake, and if that works, nothing needs fixing.